**Q: claude-code-playground has both a demos folder and a launch-demos folder. What's the difference?**

They hold different things. In anthropics/claude-code-playground, `demos/` contains what the README calls art-of-the-possible demos. Each one gives the result together with the story of how it was made, and it is not intended as a template to fork. The `launch-demos/` directory is for demos that were shown at model launches, and those come with the exact prompt and setup so that readers can try them for themselves. Someone who wants to reproduce a demo from a model launch should look in `launch-demos/`, while `demos/` is the place to read how a result was built.